**I assumed Anthropic's brand-guidelines skill only counts text as a heading once it's bigger than 24pt, so my 24pt slide title would get the body font. Is that how it works?**

No, 24pt is already inside the heading range. The brand-guidelines skill in Anthropic's anthropics/skills GitHub repository defines headings as text of "24pt and larger", also written as "24pt+", and it applies the Poppins font to them. Your 24pt title would be treated as a heading and set in Poppins, just as a 32pt title would. Lora is the font that the skill applies to body text.